A car-wash chain's booking bot prints one odd-looking object per step instead of text. Its developer turned on live output and wrote a single loop, expecting each item to be a fragment of Claude's reply.

The Claude SDK tool runner (beta), which runs tools automatically when Claude calls them, streams at two levels. The outer iteration yields one stream per turn, where a turn is one API call. The inner iteration walks the events of that stream. A single loop therefore only sees the streams themselves. Python, TypeScript, C#, Go, Java and Ruby all follow this nested shape. In TypeScript, where `findSlotTool` is the bot's own tool:

```typescript
const client = new Anthropic();
const runner = client.beta.messages.toolRunner({
  model: "claude-opus-5-6",
  max_tokens: 1024,
  messages: [{ role: "user", content: "Any slots on Saturday?" }],
  tools: [findSlotTool],
  stream: true
});

for await (const messageStream of runner) {   // one per API call
  for await (const event of messageStream) {  // events of that call
    console.log("event:", event);
  }
}
```